Before letting Claude reorganize a sailing school's lesson-booking notes, a cautious developer starts writing a script to copy every entry somewhere safe in case the rewrite goes badly.

A dream in Claude Managed Agents does not put the original at risk. Dreams, currently a research preview, are asynchronous jobs that rebuild an agent's memory store with help from past session transcripts. The workflow clones the input store and delivers its result as a separate output memory store, whose ID shows up in the dream's `outputs` array (`Outputs` in C# and Go). The input store is never modified.

Once the status is `completed`, the developer can review the output through the Memory Stores API or the Claude Console. A good result can be attached to future sessions. A poor one can be deleted or archived, and the school's original notes remain as they were.